The OpenTelemetry export in Claude Desktop sends its data to a collector, the endpoint that an organization configures to receive it. In a deployment managed with the Enterprise Admin Console, that collector is the export's only destination, and Anthropic doesn't store the exported data. The export applies if the organization configures a collector.